A tree-shaped schema, where a property points back to the whole schema, can pass the API's checks on Claude Fable 5.2 and still produce unusable data. At the self-referencing spot, the structured output holds an empty or invalid value, and nothing reports a failure. All Claude 5.5 and earlier models, plus Claude Mythos Preview, share this limitation, because Claude can't nest a value in that place. It arises from writing the root reference `"$ref": "#"` anywhere outside `$defs` and `definitions`.